**Claude started clicking by coordinates on my canvas app**

*I assumed Claude's browser use tool always targets page elements by reference, like `ref_3`. On our canvas-drawn dashboard it takes screenshots and clicks pixel positions instead. What went wrong?*

Nothing went wrong; that assumption is too strong. Element references, the handles that point at items in a page's structure, are best-effort in the browser use tool (`browser_toolset_20260801`). A highly dynamic page might not expose references that stay stable. Canvas-rendered interfaces are one such case, along with virtualized lists and pages that re-render as they scroll. On those pages the fallback, across the tool's supported models such as Claude Opus 5.5 and Claude Sonnet 5, is to work from screenshots and click at coordinates. Your executor, the code that runs Claude's calls against your browser, should expect screenshot requests and coordinate clicks there.